Adaeze, a data engineer at a retailer, wants an agent to crunch sales figures with pandas and NumPy. The container should reach one API host and not the whole internet.

A cloud environment with limited networking fits, created through the Claude API's beta Create Environment endpoint, `POST /v1/environments`. An environment's `config` sets its type, network policy and packages. The request body looks like this:

```json
{
  "name": "python-data-analysis",
  "config": {
    "type": "cloud",
    "networking": {
      "type": "limited",
      "allow_package_managers": true,
      "allowed_hosts": ["api.example.com"]
    },
    "packages": {"pip": ["pandas", "numpy"]}
  },
  "description": "Python environment with data-analysis packages."
}
```

`allowed_hosts` lists the domains the container can reach, and `packages.pip` names the Python packages to install. One line cannot be dropped: `allow_package_managers` defaults to `false` on creation and must be `true` when `packages` are specified under `limited` networking. It permits outbound access to public package registries such as PyPI and npm, beyond the hosts in `allowed_hosts`.